# Letter to a New Teammate: The Two Ways Anthropic Paired Claude Models

You asked why our notes on multimodel designs for Claude Platform keep advisors and orchestrators apart. Anthropic measured a second model in both shapes, and the setups have little in common.

In the advisor shape, an executor model does the task and consults a second model. A large result came from DeepSWE (Datacurve, arXiv:2607.07946, 2026), where Claude Sonnet 5 at low effort scored 23 points higher with an advisor than without one. Keep three details with that number. The executor was Claude Sonnet 5, not Claude Sonnet 5.5. Each pairing ran twice, on August 7, 2026. The consultations went through a client-side advisor loop rather than the advisor tool, with identical accounting and with advisor tokens metered per request.

DeepSWE itself is 113 original long-horizon engineering tasks in five languages, judged by program-based verifiers. A DeepSWE cost per task is the run's total divided by 113. If you set a pairing beside a single-model effort sweep, remember that each sweep point is one run, priced from token counts as a cache-aware approximation.

In the orchestrator shape, one model hands pieces of the work to subagents. Anthropic's internal defect-search benchmark did this on Claude Managed Agents with multiagent orchestration of the `multiagent_20261001` type. Claude Fable 5.2, Claude Fable 5.1 or Claude Opus 5.5 orchestrated at `high` effort. It called a single predefined agent once for each of 201 corpus parts, up to 25 at a time, with inline agents and dynamic workflows disabled. Subagents kept their default effort, which is `high` for Claude Sonnet 5.5 and `medium` for Claude Haiku 5.5.